After a merger, Lucía supports two groups of accountants: one signs in with Entra ID, the other with Okta. Okta wants an exact return address including the port, and she is unsure what Claude Desktop uses.

Both groups sign in to a bootstrap server, an HTTPS endpoint that returns each user's Claude Desktop configuration. In the `bootstrapOidc` object, `redirectPort` is an integer that fixes the loopback port for the sign-in redirect. Left unset, the app uses a free port each time.

For Entra ID, which accepts any loopback port, Lucía leaves it unset. For a provider that requires an exact port match, such as Okta, she sets it and registers `http://127.0.0.1:<port>/callback` there, or `http://localhost:<port>/callback` if `redirectHost` is `localhost`. In each MDM profile, she writes `bootstrapOidc` as one JSON string.